# Design note: two controls that affect CLAUDE.md in the TypeScript Agent SDK

An application that runs checks in CI has to decide which CLAUDE.md instructions and settings files come into play. Two controls matter, and they sit in different places.

**On the `query()` call: `settingSources`.** This option selects the filesystem settings to load. The first draft used `settingSources: []`, which keeps user, project and local settings from being loaded from disk, although inputs outside that option's control are still read. The draft was dropped because the job needs the repository's CLAUDE.md project instructions, and those load when `"project"` is in the list:

```typescript
import { query } from "@anthropic-ai/claude-agent-sdk";

const result = query({
  prompt: "Run CI checks",
  options: { settingSources: ["project"] }
});
```

With that value, `.claude/settings.json` is the only settings file of the three that loads. User and local settings are ignored.

**On one subagent: `omitClaudeMd`.** `AgentDefinition`, the type that configures a subagent in code, has this boolean from SDK v0.3.271 on. The log-summarizing subagent receives all of its input in the Agent tool prompt, which is the case the field is designed for:

```typescript
const logSummarizer: AgentDefinition = {
  description: "Use to condense a failing test log",
  prompt: "You summarize test failures.",
  omitClaudeMd: true
};
```

Its initial context then excludes the user, project and local CLAUDE.md files. Managed policy files are still loaded, and the flag does nothing if this agent is ever run as the main thread agent.